Granting the real path is the way to get write access when a grant made through a link has no effect in Claude Code. A symlink that sits in a writable folder and points somewhere else, or at a path that doesn't exist, stopped carrying write access on November 12, 2026. The rule arrived in Claude Code 2.1.323 and covers the Bash sandbox on macOS, Linux and WSL.